Choosing UTC midnight for both the start and the end of a range makes a daily Claude usage series comparable with any other read of the same period. The reason is rounding: the beta Usage and Cost Analytics API moves each end down, to the hour if no bucket width is given and otherwise to a UTC bucket boundary. Other times of day would be moved by a `1d` read and could leave the two reads covering different periods. The general rule is to put `starting_at` and `ending_at` on a boundary that neither read moves.